# Interview questions on server errors and overload in the Claude API SDKs

**Which 5xx statuses have their own class in the Anthropic Java, PHP and Ruby SDKs?**
Two do. A 504 becomes `GatewayTimeoutException` and a 529 becomes `OverloadedException` in Java and PHP. Ruby names them `GatewayTimeoutError` and `OverloadedError`.

**What catches a plain 500?**
`InternalServerException` in Java and PHP, or `InternalServerError` in Ruby. The class spans every 5xx, 504 and 529 included.

**How does the Rust SDK express "any server error"?**
It uses a guard: `CallError::Api(error) if error.is_server_error()`. The 4xx counterpart is `error.is_client_error()`. For a status without an `ApiErrorKind` variant, the code compares `error.status()`.

**A team handles only 529. Which overloads slip past?**
The classes go by HTTP status and error code, and they ignore the `type` in the JSON error body. A 503 whose type is `overloaded_error` counts as a 5xx and not as a 529. An error event inside a stream matches no status class and no error-code class, since its status is the stream's 200 or is missing.

**How would you catch overloads by type?**
Catch broadly, then read the type. The handlers for every error response are `AnthropicServiceException` (Java), `APIStatusException` (PHP), `APIStatusError` (Ruby), `errors.As(err, &apierr)` with a `*anthropic.Error` variable (Go) and `CallError::Api(error)` (Rust). The accessor is `type` in Ruby, `type()` in Java, `getType()` in PHP, `Type()` in Go, `error_type()` in Rust and `Type` in C#.

**Does that broad handler see stream error events too?**
In Java, PHP and Ruby it does. Go needs `errors.As(stream.Err(), &apierr)`, and Rust needs a `StreamError::Event(error)` arm.